A board-game café chain syncs its Claude access configuration into an internal wiki with plain HTTP calls. The developer wrote one fetch helper for every list and wonders why some responses stop short and whether all of them need a cursor.

The lists belong to Workload Identity Federation (WIF) in the Claude Admin API, called with an `org:admin` OAuth token. Service accounts (non-human identities), federation issuers (registered OIDC providers) and federation rules (bindings between them) come back in pages. `limit` sets the page size, from 1 to 100, and defaults to 20. A rules response looks like this:

```json
{
  "data": [{ "id": "fdrl_...", "name": "gha-deploy", "...": "..." }],
  "next_page": "..."
}
```

The helper sends that `next_page` value as the `page` query parameter on its next request. One list differs: `GET /v1/organizations/federation_rules/{rule_id}/workspaces` returns the full set without pagination.